**Permission request fields before Claude Code v2.1.211**

Claude Code clients before v2.1.211 handle two fields of `notifications/claude/channel/permission_request` differently from newer clients. They relay `description`, the summary of the tool call, raw. They cut `input_preview`, the tool's arguments as display text, to 200 UTF-16 units with a trailing ellipsis. The notification goes to a channel, an MCP server that relays approval prompts, and channels are in research preview. Treat both fields as untrusted unless you control the client fleet.